The `thinking-token-count-2026-05-13` beta header changes the shape of streamed thinking events on the Claude API. An estimate of reasoning tokens travels in an ordinary `content_block_delta` event, and its `delta` has the type `thinking_delta` plus an `estimated_tokens` field:

```sse
event: content_block_delta
data: {"type":"content_block_delta","index":0,"delta":{"type":"thinking_delta","thinking":"","estimated_tokens":150}}
```

In this example the `thinking` string is empty, and the value `150` is the approximate number of reasoning tokens since the previous estimate.